**PaidSync's GTM plugin for Claude: what skills are in it?**

Google Tag Manager Skills by PaidSync.ai, a plugin in the Claude marketplace, includes six skills for Google Tag Manager (GTM) containers:

- `gtm-container-audit` audits the container.
- `gtm-conversion-tags-check` checks conversion tags.
- `gtm-consent-mode-check` checks Consent Mode v2.
- `gtm-tag-build` plans a new tag.
- `gtm-publish-review` reviews a change before it goes live and plans the rollback.
- `gtm-cleanup` plans the cleanup of unused tags, triggers and variables.

Together they cover container audit, conversion tags check, consent mode check, tag build, publish review with rollback, and cleanup. PaidSync's listing says the skills ask for your approval before any change.